**Claude Opus 5 as a migration target from Opus 4.8 and 4.7**

Claude Opus 5 reads a missing `thinking` parameter as a request for adaptive thinking. In the Claude API, sending `thinking: { type: "adaptive" }` to this model and sending no `thinking` at all are equivalent. Opus 4.8 and Opus 4.7 handled the omission the other way and ran without thinking. Code that moves from either of them to Claude Opus 5 by changing only the model name will begin to think.

```typescript
const response = await client.messages.create({
  model: MODEL_ID, // Claude Opus 5: runs adaptive thinking
  max_tokens: 16000,
  messages: [{ role: "user", content: "What is the capital of France?" }],
});
```